**Starting Claude Code with an API key instead of a browser login**

A developer who already has an API key can avoid the browser window that Claude Code opens for login on first launch. With the key placed in the environment, Claude Code asks whether it should use that key, and approving it allows the login prompt to be skipped. The environment variable to set for this is `ANTHROPIC_API_KEY`.